**Declaring header injection for a credential**

The egress gateway of a self-hosted Claude Managed Agents server, a proxy between sandboxes and the internet, puts secrets only into request headers. Each environment variable credential has to declare header injection explicitly, with the JSON value `{"header": true}`, since the server refuses with `400` a request that omits it. The field that takes this value is `injection_location`. Its spelling is `injectionLocation` in the Java and PHP SDKs and `InjectionLocation` in the C# and Go SDKs.